**Saved Claude Tag settings that aren't taking effect**

Settings on a Claude Tag workspace or channel page are kept even when the page reports that they aren't applied. One cause on the Team plan is that Claude is switched off in Slack channels, and turning on **Respond in channels** on the **Slack** page resolves it. That case shows this notice: "These settings aren't applied while Claude Tag is disabled. They're saved and will take effect once it's enabled."